Before changing anything, Mei, an identity engineer at a retailer, wants proof that Okta gives Claude one address when creating seats and another when staff log in.

This is how to confirm an Okta SSO/SCIM email mismatch on a Claude Enterprise plan or a Console organization using SCIM provisioning. For the SCIM side, Mei opens Applications → [Claude App] → Provisioning → To App → Attribute Mappings and finds the email (or `userName`) row. Its Value column shows the Okta expression being sent.

The single sign-on (SSO) side depends on the protocol. With SAML, she goes to Sign On → SAML Settings → Edit → Attribute Statements and reads the Value of the email attribute. With OIDC, she goes to Sign On → OpenID Connect ID Token and reviews the Claims section for email. If the SCIM and SSO values reference different Okta fields, the mismatch is confirmed.